**Side effects of setting `autoUpdaterEnforcementHours`**

`autoUpdaterEnforcementHours` does more in Claude Desktop than shorten the 72-hour window after which a downloaded update is forced to install. Setting it has two further effects. First, the enforced restart comes as soon as the window ends, with no wait for a pause in user activity, although it still holds off while Claude is working on a task or the update server gives no answer. Second, an automatic update skips the wait of up to 12 hours that otherwise applies on a Low Data or metered network.